# How to supply answers and seed documents to the privacy-legal interview

The cold-start-interview skill in the privacy-legal plugin (GitHub repository anthropics/claude-for-legal) builds a practice profile, the configuration that the plugin's commands read. These steps follow the rules that the skill sets for Claude.

1. **Gather the three seed documents.** They are your privacy policy, your data processing agreement (DPA) template and one reference privacy impact assessment (PIA). Claude is told to fill the profile only from these and your typed answers, not from `~/CLAUDE.md`, personal Claude history, other conversations or ambient context. If something relevant already appears in the conversation, Claude is to ask before using it.

2. **Expect small batches.** The limit is 2-3 answerable prompts per turn with subparts counted, so a question with 5 subparts counts as 5. Structured tap-through questions are preferred where possible, and a batch is too large if you must scroll to answer it.

3. **Tap through the quick questions and take time on the rest.** Controller vs. processor and regulatory footprint are quick. The seed documents, DPA negotiating positions and the systems list for data subject access requests (DSARs) need typing or uploads, and there Claude is told to say that it will wait and to hold until you respond.

4. **Deliver each seed document or skip it.** You can paste the contents, share a file path or URL, or say "skip for now," in which case the gap is flagged in the practice profile.

5. **Review the open items.** Before writing the profile, Claude is to list skipped or placeholder answers, especially the seed documents and DPA positions, and ask whether you want to fill them now. Every `[PLACEHOLDER]` should be your deliberate choice. A skipped DPA template or reference PIA is noted with `[POSITIONS UNTESTED]` so that downstream skills know.